`self_hosted` is the Claude Managed Agents environment type in which the developer's worker must supply and run the file and bash tools of the prebuilt toolset `agent_toolset_20260401`. Its counterpart, `cloud`, leaves that job to Anthropic, which runs those tools on the session's container. One exception spans both types: `web_search` and `web_fetch` execute on Anthropic's servers whichever environment is chosen.